The plugin-settings skill (plugin-dev plugin, anthropics/claude-plugins-official) gives naming rules for Claude Code plugin settings files. The three things to do are to use the `.claude/plugin-name.local.md` format, match the plugin name exactly, and use the `.local.md` suffix for user-local files. The three things to avoid are placing the file in a directory other than `.claude/`, naming it inconsistently, and using a plain `.md` extension without `.local`, because such a file might be committed.